A company with several Claude Enterprise and Claude Platform organizations can set single sign-on, directory sync (SCIM), domain verification, groups, and Compliance API keys once, instead of from each organization's individual settings. Admins do this at admin.claude.com, a console belonging to the parent organization, which stands for the company across those organizations. Anthropic calls this centralized management, and it is generally available for Claude Enterprise.